A shift supervisor at a data centre, Yuki, is scripting the evening handover. Some tickets go to a named technician, some should have no owner overnight, and the rest can be given out by the system.

One Jira Cloud endpoint covers all three cases. The `jira-api` skill in Anthropic's anthropics/claude-tag-plugins repository documents `PUT /rest/api/3/issue/{keyOrId}/assignee`, where the value of `accountId`, Jira Cloud's identifier for a user, decides the outcome:

```
{"accountId":"..."}
{"accountId":null}
{"accountId":"-1"}
```

The first body assigns the user with that ID. The second, with a JSON `null`, unassigns the issue. The third, with the string `"-1"`, assigns it automatically. Yuki sends one of these bodies per ticket, replaces `{keyOrId}` with the issue's key or ID, and includes `Content-Type: application/json` because the request has a body.